Sample Queries is the part of the data-context-extractor skill's domain template, in Anthropic's Data Analyst plugin, that holds SQL examples, each labelled by its purpose. It has three slots. The first is a basic query that applies the domain's standard filters:

```sql
-- [Brief description of what this query does]
SELECT
    [columns]
FROM [table]
WHERE [standard_filters]
GROUP BY [grouping]
ORDER BY [ordering]
```

The second holds another common query, and the third holds a more complex pattern built on a common table expression (CTE), written with `WITH ... AS`.